The `resources[]` array of a Claude Managed Agents session is where a memory store gets attached. A memory store (public beta) is a workspace collection of text documents that persists across sessions. After attachment it is mounted into the container as a filesystem directory, which the agent reads and writes with its ordinary file tools. A note in the system prompt informs the agent of the mount. In Python:

```python
session = client.beta.sessions.create(
    agent=agent.id,
    environment_id=environment.id,
    resources=[{"type": "memory_store", "memory_store_id": store.id}],
)
```